**Cloud credentials such as `AWS_ACCESS_KEY_ID` in Claude Code managed settings**

`AWS_ACCESS_KEY_ID` and `GOOGLE_APPLICATION_CREDENTIALS` are examples of cloud credentials that a computer's managed settings can set for Claude Code. Such a credential stops Claude Code from using the Enterprise Admin Console connection when the base URL on the console's **Connection** page isn't the cloud provider's own service address. A VPC endpoint qualifies as the provider's own service address. Microsoft Foundry is the exception: no base URL qualifies there. Running `/status` in Claude Code names the credential involved.